**In-Client OAuth and Web OAuth in Zoom Apps Compared**

Zoom Apps are web apps that run inside the Zoom client. In the architecture described by the Zoom plugin's `zoom-apps-sdk` skill (anthropics/knowledge-work-plugins), the frontend sits in Zoom's embedded browser, a backend takes care of OAuth and API calls, and the Zoom Apps SDK bridges them. The skill contrasts two ways to authorize a user.

| | In-Client OAuth | Web OAuth |
|---|---|---|
| Mechanism | The SDK's `authorize()` method | A web redirect |
| User experience | The user stays in Zoom, with no browser redirect | The user goes through a browser redirect |
| When the skill uses it | Preferred, for the better user experience | Needed only for the initial install from the Zoom Marketplace |

The skill says to always implement PKCE, which pairs a `code_verifier` with a `code_challenge`.

Guest or anonymous access is a further case. For it, the skill combines Guest Mode, which has three authorization states, with the `promptAuthorize` flow from In-Client OAuth. Its Guest Mode example covers the path from unauthenticated to authorized.

Session handling has its own requirement, set by the embedded browser. Cookies must carry `SameSite=None` and `Secure=true`. When those settings are missing, sessions fail silently, so a developer gets no error pointing at the cookie configuration.